`AnthropicBedrock` is the Anthropic Python SDK client that a platform uses to send an Enterprise Frontier Safeguards (EFS) request on Amazon Bedrock. Create it with `aws_region` set to the Region of the end customer's project. Then call `client.messages.create` with two IDs beyond the model, token limit and messages: the linked user profile in `user_profile_id`, and the project in `extra_headers`.

```python
from anthropic import AnthropicBedrock

client = AnthropicBedrock(aws_region="us-east-1")

message = client.messages.create(
    model="us.anthropic.claude-fable-5-2",
    max_tokens=128,
    messages=[{"role": "user", "content": "Hello"}],
    user_profile_id="uprof_011CZkZCu8hGbp5mYRQgUmz9",
    extra_headers={"X-Amzn-Bedrock-ProjectIdentifier": "proj_abc123def456"},
)

print(message.content)
```